Keyword research and the tracking of search engine optimization (SEO) are tasks that an agency can carry out from Claude without opening a dashboard. The plugin offering them lists `keywords_for_site`, `keywords_generate_clusters`, `keywords_difficulty` and `keywords_analyze_competitor` among its tools. That set of keyword tools is part of Abency, which appears in the Claude marketplace as a way to manage all of an agency's brands.